When a federation rule points at a service account you want to rename, the rule should be updated to the new account before the old one is archived. In the Anthropic Terraform provider, a rename is a replacement, so the order of operations matters. Disable deletion protection in an apply of its own, apply the new name next, and finish by applying `deletion_protection = true`. Before any of those applies, add the setting that has Terraform create the new account and update the rule first:

```hcl
lifecycle { create_before_destroy = true }
```